The migration checklist for a warehouse shift-swap bot has a line reading "handle saved reasoning across accounts," and nobody knows how long it will take. The bot is moving to Claude Haiku 5.5. It keeps each worker's chat in a database and sends the history back when the worker returns, always through the company's single account.

This line can be crossed off. Claude Haiku 5.5 restricts its thinking blocks (the `thinking` content blocks in a response) to the account that produced them or an account linked to it. The restriction matters only to an application that stores conversations and replays them through a different account, and this bot never changes accounts.

A separate rule still applies to it. Changing earlier turns invalidates thinking blocks on Claude Haiku 5.5, so a bot that sends those blocks back keeps its conversations append-only.